Caterers and florists join an event planning company's Slack channels as guests for a few weeks at a time. The developer has never configured anything about guests and wonders which rule Claude follows while they are present.

The `guest_policy` setting of the Claude Tag API (beta, Claude Enterprise organizations only) controls what Claude does while a Slack guest is in the channel. It takes a guest policy object, not a boolean or a string. The nearest level that sets it wins: the channel, then its workspace, then the organization's Slack defaults. If none of them has a value, this one applies:

```json
{"type": "restrict"}
```

To see the policy in effect, the developer reads the channel with the `include_inherited` query parameter set to `true`; `guest_policy` is then never `null`. In claude.ai the label is **How should Claude work in channels with guests**.